**Audit, sync and Activity Feed: a division of labor**

Three Claude Tag tools cover separate questions about Claude's setup in Slack.

- A **settings audit** through the Claude Tag API shows what applies in each channel and where Bundles (named sets of access such as connectors and repositories) are attached.
- **Syncing settings from version control** checks channels against configuration that you keep.
- **Claude Tag Activity Feed events** show who changed a setting.

The Claude Tag API is a beta offered only to Claude Enterprise organizations.